A junior developer at a publishing house, Tobias, is asked to remove an old agent setup. He starts drafting a JSON body with the identifier inside it and wonders which field name the server expects.

No such field is needed. The Delete Environment endpoint of the Claude API (beta) identifies its target through a single path parameter, `environment_id`, which is a string placed in the URL: `DELETE /v1/environments/{environment_id}`. Environment IDs look like `env_011CZkZ9X2dpNyB7HsEFoRfW`. Tobias drops his draft body and writes the ID into the address instead:

```bash
curl https://api.anthropic.com/v1/environments/env_011CZkZ9X2dpNyB7HsEFoRfW \
    -X DELETE \
    -H 'anthropic-version: 2026-10-21' \
    -H 'anthropic-beta: managed-agents-2026-04-01' \
    -H "Authorization: Bearer $ANTHROPIC_API_KEY"
```

Since `environment_id` is the endpoint's only path parameter, that one string determines which environment gets deleted.